An economics lecturer preparing a seminar wants evidence of how businesses really use AI, drawn from recorded usage and covering many industries. One dataset that fits is Anthropic's 2025 Economic Index, which analyzed over 3.5 million anonymized Claude conversations to understand how AI is being used across industries. As summarized in Anthropic's 2026 State of AI Agents report, the findings showed enterprises moving beyond experimentation toward systematic deployment. The adoption was uneven, which gives the seminar its discussion point. Usage was concentrated in areas where two conditions held: AI capabilities were strongest, and organizational barriers were lowest. The report says the Index therefore reveals both where agentic adoption succeeds and where it stalls.